Create a fresh staff organization or connect an existing one: either way, a company serving Claude to customers ends up with a link it can't undo, and later portal changes are limited to a person with admin rights over every linked organization. Both routes begin at the same place. Choose the customer-traffic organization in the Verification Portal, look under **Programs**, and follow the steps on the **Enterprise Frontier Safeguards** card, which covers the EFS beta.